# How to Test Whether a Second Model Pays on Claude Platform

Anthropic measured a second model in two shapes. An advisor is consulted by an executor, the model doing the task. An orchestrator delegates parts of a task to subagents. Results varied widely, so test either shape with these steps.

1. **Run the same executor alone as a baseline.** On DeepSWE, a set of 113 long-horizon coding tasks, adding an advisor lifted a low-effort Claude Sonnet 5 executor 23 points over that baseline.

2. **Record the mechanism.** The DeepSWE pairings ran through a client-side advisor loop. They did not use the advisor tool, so the 23 points are not a measurement of that tool.

3. **Count consultations.** On GPQA Diamond, Claude Haiku 5.5 and Claude Sonnet 5.5 were given the advisor tool with Claude Opus 5.5 behind it, but no prompt requested consultations. Both executors made zero advisor calls.

4. **Repeat runs before trusting a small gain.** Those unused-advisor pairings still came out 0.5 points (Haiku 5.5) and 1.0 points (Sonnet 5.5) ahead, differences that fell within run-to-run noise.

5. **For an orchestrator, compare against both models alone.** On Anthropic's internal defect-search benchmark on Claude Managed Agents, Opus 5.5 directing Sonnet 5.5 subagents scored F1 0.831 for $139 USD per run. Sonnet 5.5 alone scored 0.760 for $103. Opus 5.5 alone scored 0.827 for $200 at `medium` effort and 0.850 for $236 at `high`.

6. **Price the whole run.** On Claude Managed Agents, add session runtime to token cost with prompt caching, and note whether cache writes used the 5-minute duration or the costlier 1-hour duration.